# HIPAA or FERPA restriction: destinations limited, SDK spans unaffected

A HIPAA or FERPA data-handling restriction with Anthropic narrows what Claude API OpenTelemetry destinations send. Their content mode, the setting that normally decides whether prompts and responses are included, no longer matters: only metadata is exported. Three items are removed from that metadata as well:

- `user.id`
- `custom_id` on batch requests
- refusal categories

Spans emitted by the Anthropic SDK fall outside the restriction and aren't affected.